# Troubleshooting the Claude Cookbook memory notebook

These entries concern the Python notebook "Memory & context management with Claude Sonnet 4.6", published May 22, 2025.

**The API key is not found.** The notebook reads the key from a `.env` file. Run `cp .env.example .env`, then add `ANTHROPIC_API_KEY` to that file. Keys come from https://console.anthropic.com/.

**Packages are missing.** Repeat the environment steps: `python -m venv .venv`, then `source .venv/bin/activate` on macOS or Linux (`.venv\Scripts\activate` on Windows), then `pip install -r requirements.txt`.

**You are unsure whether your model supports the memory tool.** The memory tool (`memory_20250818`) lets Claude keep notes across conversations. The notebook named as supported Claude Sonnet 4.6 (`claude-sonnet-4-6`), Claude Sonnet 4 (`claude-sonnet-4`), Claude Haiku 4.5 (`claude-haiku-4-5`), Claude Opus 4.1 (`claude-opus-4-1`) and Claude Opus 4 (`claude-opus-4`).

**You want thinking management, but thinking is off.** Thinking management is the context editing strategy `clear_thinking_20251015`, which manages extended thinking blocks. Thinking must be enabled for it, so turn thinking on before you use it.

**The agent struggles despite a large context window.** The notebook put the window of the Claude 4 family at 200k tokens and described four challenges that remain at that size. Complex tasks or long conversations can exceed it. Large contexts are expensive to process, since attention scales quadratically. Similar tasks need their context re-explained in each conversation. Once the context fills, earlier important information is lost. The memory tool targets the re-explaining, and context editing, which manages context automatically, keeps long sessions manageable.